The `tres-import-contacts` skill in the TRES Finance plugin for Claude Code guards against two quirks of Excel CSV files. According to the skill, Excel-saved CSVs include a UTF-8 byte-order mark, or BOM (`\ufeff`), that corrupts the first column header, so it always opens CSVs with:

```python
encoding='utf-8-sig'
```

European Excel exports use `;` in place of `,`. If comma parsing doesn't find the expected headers, the skill retries with a semicolon delimiter.